"Agent toolset" is the Claude Managed Agents term for an agent's built-in tools, and these tools execute in a sandbox. In the beta on Amazon Bedrock, that sandbox has two possible homes: the developer's own AWS account or the developer's own machine. The choice is made for each session, so it is settled when a session is created.